Nothing gets attached when the bucket offered for transcripts fails a check, not even the `safeguards_storage` in that request. The Admin API answers this External Storage attach (customer-owned storage for Enterprise Frontier Safeguards, in beta) with a 400. Most checks are resolved by acting on their `message` and repeating the call, with `already_registered` and `transcripts_support` as exceptions. A single `transcripts_support` check under `storage_verification_failed` is fixed that way on Google Cloud Storage, whereas on Amazon S3 a repeat doesn't help and the `message` says why. The refused field is `transcripts_storage`.